The Messages API runtimes and the Agent SDK runtimes are two of the ways Anthropic's commerce-agents repository (Claude Commerce Agents) runs its shopping and merchant agents. The support matrix in the repository's deployment guide marks both of them "Yes" on every platform it lists: the Anthropic API, GCP Vertex AI, AWS Bedrock, Microsoft Foundry, and an in-house gateway. Neither runtime path has a gap in that matrix.